Customers at a hardware store's paint counter use a tablet assistant, and nearly every request includes the same long surface-preparation guide. The developer wants to mark that guide for caching and is unsure whether a citable document can carry such a marker.

It can. The guide is a `search_result` block, the Claude Platform content block for retrieved text that Claude can cite. Beyond its required `type`, `source`, `title` and `content`, the block has two optional fields. One is `citations`, which turns attribution on. The other is `cache_control`, an object holding cache control settings, for example `{"type": "ephemeral"}`. It sits at the top level of the block, next to `title`:

```json
{
  "type": "search_result",
  "source": "https://guides.example.com/surface-prep",
  "title": "Surface Preparation Guide",
  "content": [{ "type": "text", "text": "Sand glossy surfaces before priming." }],
  "citations": { "enabled": true },
  "cache_control": { "type": "ephemeral" }
}
```